Tickets at a web hosting company are sorted by a support triage agent on Claude Managed Agents. One ticket contained hidden instructions, and the agent followed them. The session was rated high risk, and the administrator is deciding what to change.

When risk detection in Managed Agents flags an agent, the finding recommends a fix under **What to do**. For a support triage agent that followed instructions hidden in a ticket, the fix is to turn off the tools that the agent doesn't need.

The administrator can click **Open agent** and make the change personally, or use **Open in** under **Fix with Claude Code** to send the fix prompt to Claude Code. Sessions that already exist keep their original tools, so each one needs its tools updated or must be archived.